The Set RBAC Group Claude Code Managed Settings endpoint (beta, Claude Enterprise organizations only) can be called with curl. This request gives the RBAC Group in `$RBAC_GROUP_ID` a settings document that denies reading `.env`, replacing any stored document. `$ANTHROPIC_API_KEY` must be an organization-level Admin API key with `write:claude_code_managed_settings`.

```bash
curl https://api.anthropic.com/v1/organizations/claude_code/managed_settings/rbac_groups/$RBAC_GROUP_ID \
    -H 'Content-Type: application/json' \
    -H 'anthropic-version: 2026-10-21' \
    -H 'anthropic-beta: ce-claude-code-managed-settings-2026-10-06' \
    -H "Authorization: Bearer $ANTHROPIC_API_KEY" \
    -d '{"settings": {"permissions": {"deny": ["Read(./.env)"]}}}'
```